Whether a contract term needs to go up to an approver is judged against three items in the team's playbook: the stated position, the fallbacks, and the list headed "automatic escalation regardless of dollar value." All three live in the practice profile file `~/.claude/plugins/config/claude-for-legal/commercial-legal/CLAUDE.md`. In Anthropic's commercial-legal plugin from the claude-for-legal repository, the escalation-flagger skill has Claude consult that file for the calibration rather than carrying the calibration itself.